Data engineer Chidi joins a table of admin changes to Claude plugin settings onto a table of plugins by identifier. Older rows and a few recent ones fall out of the join, because the identifier column is empty.

The rows are `plugin_installation_preference_updated` activities from the Compliance API activity feed (`GET /v1/compliance/activities`), logged when an org admin changes a plugin's installation preference. Their `plugin_id` identifies the plugin that had that name in that marketplace when the change was made.

It may be null or absent in two cases. The activity may have been recorded before the field was introduced, or the plugin could not be found, for example because it had already been deleted. Chidi switches to a join that keeps unmatched rows and falls back on `marketplace_id` and `plugin_name`, which are non-optional strings on this activity.